**We shipped "Continue with Claude" sign-up for our connector in a prototype and it worked fine. Since it's visible to users, it's generally available and the endpoints are frozen, right?**

No on both counts. Signing in with Claude, which includes letting new users sign up while they add your connector, is a Beta Service. That means prerelease software: its endpoints, its parameters (`idp_hint=claude` is one) and its behavior can all change while the beta lasts, and it might not be suitable for production use.

On the legal side, the feature is provided under your agreement with Anthropic, such as the Commercial Terms of Service, together with the Service Specific Terms. Weigh the beta status before moving the prototype to production, and expect that the integration may need updates.